**Higher token counts on Claude Opus 5.6**

Higher token counts are something to allow for when Messages API code arrives at Claude Opus 5.6 from Claude Opus 4.6, Claude Opus 4.5 or Claude Opus 4.1. The same text can take more tokens on Claude Opus 5.6 than on those three models. Claude Opus 5.6 also costs less per token than each of them, so both the count and the per-token price can change. Build the higher counts into your limits and your estimates.